**My understanding is that the TRES Finance ERP rule skill won't move on until I've signed off on the inventory approach. Have I got that right?**

You have. In Step 2 of `tres-erp-rule-suggestions`, Claude reads `org_info.txt`, the file holding the organization's name, display name and cost basis mode, and determines that mode, which is either `by_wallet` or `by_asset`. The skill calls this "the single most important decision" because it determines the entire inventory rule architecture. The step ends with the instruction "STOP HERE": Claude is told to confirm the inventory strategy with the user before proceeding to anything else.